Reviewing a message before it is posted is the last step of a messaging workflow Anthropic described for Claude on January 26, 2026. Earlier steps include searching and retrieving past conversations for context, generating a draft, and editing and formatting it in a formatted preview. All of this happens in an interactive connector, a tool that opens in the chat using MCP Apps, and the connector is Slack (from Salesforce).